**I'm new to Zoom's React Native Meeting SDK. What do I import to reach the SDK from my components, according to the Zoom plugin for Claude?**

The Provider Hook Pattern example imports two names from one package. That example belongs to the React Native Meeting SDK skill of the partner-built Zoom plugin, which lives in the GitHub repository anthropics/knowledge-work-plugins. The import line is:

```tsx
import { ZoomSDKProvider, useZoom } from '@zoom/meetingsdk-react-native';
```

`ZoomSDKProvider` is the provider, and `useZoom` is the hook that a component calls to get the SDK wrapper, the object that carries the meeting methods. Along with the import, the example gives one piece of general advice: "Use wrapper context consistently."